**What does the `instructions` field on a Claude Tag Bundle actually do? I spotted it while reading Bundles through Terraform and wasn't sure who those instructions are for.**

They are for Claude. In the `anthropic_beta_claude_tag_bundles` data source of the Anthropic Terraform provider, a Bundle's `instructions` attribute holds text that is added to the instructions of every session that can use that Bundle. The word "added" matters here: the text joins the instructions that the session has.

A Bundle doesn't have to carry any, and the attribute is null when it has none, so a configuration that reads it should allow for null. On this data source, `instructions` is a read-only String on each entry of `items`. The provider is in public beta.